**Q: As a security engineer, I'm wary of letting coding agents act more independently. What does Anthropic suggest doing first, and what does it do internally?**

Anthropic's "The path to an AI-native SDLC" (December 17, 2026) advises setting limits on what agents can reach before you give them more autonomy. One mechanism is Claude Code's sandbox, which limits where shell commands can write and which sites they can reach. Anthropic reports that in its internal use the sandbox cut permission prompts by 84%. Its engineers also code on remote virtual machines (VMs), where agents can reach only an approved list of destinations. For detailed best practices, the authors point to the enterprise guide to securing coding agents.